**`AppendMessages` on the Go tool runner**

`runner.AppendMessages()` is a convenience method of the Anthropic Go SDK's beta tool runner that adds messages to a conversation already in progress. The tool runner is the helper that loops between Claude and your tools. The method is an alternative to appending to the exported `runner.Params.Messages` field yourself. With the streaming runner, messages must not be added while a compaction response (beta `compact-2026-09-04`) is streaming, or the stream ends with an error.

```go
runner.AppendMessages(anthropic.NewBetaUserMessage(
	anthropic.NewBetaTextBlock("Now check the weather in London too"),
))
```